Running one area of work on a particular model, without affecting anything else, takes a single choice when an organization deploys Claude Desktop with its own model provider. Pick the model inside the Cowork project, and the project retains it. From then on, each task launched from the project's page starts on it, while chats and tasks elsewhere carry on with their own model.